**claude-automation-recommender on Go and Rust projects**

The claude-automation-recommender skill in the claude-code-setup plugin gives one quick-reference recommendation each for Go and Rust. A Go project gets a hook that runs gofmt on Edit, and a Rust project gets a hook that runs rustfmt on Edit. Hooks are commands that Claude Code runs automatically in response to its events. Elsewhere in its hooks reference, the skill detects Go by `go.mod` and Rust by `Cargo.toml`, and describes both as PostToolUse hooks.